**I haven't configured my practice profile for the privacy-legal plugin yet. Can I still try use-case-triage?**

Yes. The use-case-triage skill, part of the privacy-legal plugin in Anthropic's claude-for-legal repository, has a provisional mode that starts when you say "provisional." Triage then runs as normal, but on generic defaults: a middle risk appetite, a lawyer role, and US jurisdiction, which here means the CCPA plus common federal sectoral baselines. The fourth default is no playbook. Instead of matching your activity against privacy commitments that your company has configured, Claude classifies it from general privacy-law principles. The result shows how the skill works, but it is built on those assumptions and not on your organization's actual positions.